**Q: Zoom Scribe batch endpoints? I need submit, list, status, cancel and per-file results.**

Batch mode in Zoom AI Services Scribe runs asynchronous jobs, and the `scribe` skill in the partner-built Zoom plugin for Claude lists five endpoints for it:

| Method | Path | Use |
|---|---|---|
| `POST` | `/aiservices/scribe/jobs` | Submit an asynchronous batch job |
| `GET` | `/aiservices/scribe/jobs` | List jobs |
| `GET` | `/aiservices/scribe/jobs/{jobId}` | Inspect a job's summary or state |
| `DELETE` | `/aiservices/scribe/jobs/{jobId}` | Cancel a queued or processing job |
| `GET` | `/aiservices/scribe/jobs/{jobId}/files` | Inspect per-file results |

Submitting and listing share one path and differ by HTTP method, as do inspecting and cancelling a job. For tracking progress, the skill's workflow allows polling job and file status or receiving webhook notifications.